**Getting a file's content versus its metadata in TypeScript (beta)**

What a file contains and the metadata about it come from separate endpoints. A GET on /v1/files/{file_id} gives the metadata, typed as `BetaFileMetadata`, while the content requires the /content suffix and arrives as a `Response`. In the beta namespace of the Anthropic TypeScript SDK, the metadata request is `client.beta.files.retrieveMetadata` and the content request is `client.beta.files.download`. Both are called on the SDK client `client` with the file's ID, followed by request parameters written here as `params`.

```ts
// GET /v1/files/{file_id}
client.beta.files.retrieveMetadata(fileID, { ...params });
// GET /v1/files/{file_id}/content
client.beta.files.download(fileID, { ...params });
```